Ten seconds is all Docker allows by default between the stop signal and SIGKILL, and a self-hosted Claude Managed Agents (beta) worker that is killed before teardown loses unsynced memory edits. The recommended allowance is 60 seconds, rising to 210 seconds if the worker uses the Python SDK. An orchestrator takes that number as its termination grace period. With `docker run`, it goes in a flag, shown here for Python:

```bash
docker run --stop-timeout 210 <python-worker-image>
```